One end customer's traffic to Claude can be turned away even when the ID attached to it is well formed. Amazon Bedrock is able to refuse such requests, and so is Claude Models on Google Cloud (Google managed). The condition that allows the refusal is an open restriction or ban on that customer's user profile, the record whose ID your application sends with each request to attribute it.